`pending`, `running` and `evaluating` are the three values that `outcome_evaluations[].result` reports before an evaluation has completed in Claude Managed Agents (beta). They appear when a client polls `GET /v1/sessions/{session_id}` for a session that has an outcome, meaning a defined end result that a grader checks against a rubric. Any of the three tells the client that no completed evaluation result is available for that entry yet.